**We still run claude-opus-4-5-20251101 in one service. I figured OpenTelemetry export from the Claude API only works with the newest models. True?**

No, `claude-opus-4-5-20251101` is supported. OpenTelemetry export from the Claude API supports these models:

- Fable: `claude-fable-5-2`, `claude-fable-5-1`, `claude-fable-5`
- Mythos: `claude-mythos-5-2`, `claude-mythos-5-1`, `claude-mythos-5`, `claude-mythos-preview`
- Opus: `claude-opus-5-6`, `claude-opus-5-5`, `claude-opus-5`, `claude-opus-4-8`, `claude-opus-4-7`, `claude-opus-4-6`, `claude-opus-4-5-20251101`
- Sonnet: `claude-sonnet-5-6`, `claude-sonnet-5-5`, `claude-sonnet-5`, `claude-sonnet-4-6`
- Haiku: `claude-haiku-5-5`, `claude-haiku-4-5-20251001`

Compare the model IDs that your other services send against these entries exactly, since two of them (`claude-opus-4-5-20251101` and `claude-haiku-4-5-20251001`) carry a date suffix.